A cautious release engineer wants to see exactly what will be sent to Anthropic before anything is created in the company's account.

The deploy script in Anthropic's commerce-agents repository, `scripts/deploy_managed_agent.sh`, suits this, because it is a dry run by default. It resolves the Managed Agents manifest through `commerce_common.manifest`, and without extra flags it only prints the `/v1/agents` body:

```bash
scripts/deploy_managed_agent.sh shopping-agent/managed-agents/shopping-agent
```

Once the output looks right, the engineer exports the API key and the address of the storefront MCP server, then adds `--live`:

```bash
export ANTHROPIC_API_KEY=<API_KEY>
export STOREFRONT_MCP_URL=https://<YOUR_HOST>/mcp
scripts/deploy_managed_agent.sh shopping-agent/managed-agents/shopping-agent --live
```

The live run posts the manifest for the shopping agent: it uploads the five skills, creates the agent and prints its id, which later sessions need.